Does your node group use a custom template, or do its SPIFFE IDs contain a pod or container name? If so, treat the workload as a special case and look into it before following the standard steps for federating Idira Secure Workload Access (SWA) to the Claude API. A workload on a Unix host with default settings gets an ID made of the trust domain, the node group, the word `workload` and an identifier, per the template `spiffe://<trust-domain>/<node-group>/workload/<identifier>`.